A radio station's archivist has a Python generator that yields recordings in small pieces, and she wants to send those pieces through the Claude client's general-purpose request methods without joining them first. In version 1.x of the `anthropic` Python SDK, the generator belongs in the `content=` argument. That argument carries raw payloads, and it also accepts iterators for streaming uploads through `client.post`, `client.put` and `client.patch`.

```python
def pieces(path):
    with open(path, "rb") as f:
        while block := f.read(65536):
            yield block

client.put("/v1/example", content=pieces("show.wav"), cast_to=httpx2.Response)
```

The path `/v1/example` is only a placeholder. Passing the generator as `body=` is the mistake to avoid: on `client.get`, `client.post`, `client.put`, `client.patch` and `client.delete`, whatever goes into `body=` is now always JSON-serialised, so it suits JSON data only.